From a laptop connected straight to the Claude API, the diagnostic passed. The live system, a hotel-booking concierge on Claude Fable 5.1, reaches the API through a company gateway, and the on-call engineer wonders whether the laptop result carries over.

It may not. The diagnostic is the self-test of `drop_block_probe.py`, the Python probe for preserved thinking, the check that binds each `thinking` block to the conversation before it. The test depends on the `anthropic-beta` header, which carries `thinking-binding-controls-2026-08-01`, and on the `block_binding` field. A gateway or proxy between the application's harness and the API can drop either one.

The engineer should run the self-test through the same path that production uses, gateway included, with a test key and never against production traffic. If the edited replay then shows no drop, the probe prints `NOT WIRED` and exits 1, and measurement waits until that is fixed.